**Briefing: the back-office agents in Claude for Financial Services**

*Subject.* Five of the named agents in Anthropic's anthropics/financial-services repository cover fund administration, finance operations and onboarding.

*Fund admin and finance ops.* Four agents belong to this group. The Valuation Reviewer ingests GP (general partner) packages, runs the valuation template and stages LP (limited partner) reporting. The GL (general ledger) Reconciler finds breaks, traces their root cause and routes them for sign-off. The Month-End Closer handles accruals, roll-forwards and variance commentary. The Statement Auditor audits LP statements before distribution.

*Operations and onboarding.* The KYC (know your customer) Screener is the agent for this function. It parses onboarding documents, runs the rules engine and flags gaps.

*Stated limits.* The README says that the agents do not post to a ledger or approve onboarding, and also that they do not make investment recommendations, execute transactions or bind risk. They draft analyst work product, including models, memos, research notes and reconciliations, for review by a qualified professional, and every output is staged for human sign-off. Nothing in the repository constitutes investment, legal, tax or accounting advice. Verifying outputs and complying with the laws and regulations that apply to the firm are the user's responsibility.

*Adoption.* An agent's name describes the workflow that it runs. Because each agent plugin bundles the skills it uses, installing the agent is sufficient. The README presents all of the agents as starting points and expects a firm to tune their prompts, skills and connectors to its own way of working.